A warehouse dashboard lets Claude look up stock levels through a tool while the reply streams. The PHP developer plans to pass the tool's arguments straight into the inventory lookup and asks whether they can always be trusted.

They need a check first. The Claude PHP SDK's `createStream` takes tool definitions through `tools:` (named parameters need v0.5.0 or later), and `MessageAccumulator` assembles the events into a message whose tool input is already parsed:

```php
use Anthropic\Lib\Streaming\MessageAccumulator;

// $tools holds the tool definitions
$stream = $client->messages->createStream(
    model: 'claude-opus-5-6',
    maxTokens: 64000,
    tools: $tools,
    messages: [['role' => 'user', 'content' => 'Check the stock level of item A-100']],
);

$accumulator = MessageAccumulator::forMessages();
foreach ($stream as $event) {
    $accumulator->accumulate($event);
}
if (!$accumulator->isComplete()) {
    throw new RuntimeException('The stream ended early');
}
$message = $accumulator->message();
```

If the tool input isn't valid JSON, it comes back empty. The dashboard should validate the input before it runs the lookup.